# Code review: one tool for every HTTP method

An engineer preparing an MCP connector for Anthropic's connector directory asked for feedback on a server for the team's own issue tracker. An MCP connector is a server that exposes tools Claude can call, and this one exposed a single tool:

| Field | Value |
|---|---|
| Name | `api_request` |
| Parameter | `method`, accepting GET, PATCH or DELETE |
| Description | "Makes a request to the API" |

**Comment 1 (blocking).** This tool takes a safe HTTP method (GET) and unsafe ones (PATCH, DELETE). Directory review rejects any single tool that mixes the two groups, and a catch-all `api_request` with a `method` parameter is exactly the pattern to avoid.

**Comment 2 (blocking).** A sentence in the description explaining which calls are safe won't fix comment 1. The operations have to live in different tools: one read-only tool and at least one write tool, ideally with writes divided by action type (create, update, delete).

**Comment 3 (blocking).** The caller builds the endpoint path, so the description has to link to the target API or name it explicitly. "Makes a request to the API" with nothing more fails. A purpose-built tool that calls one fixed endpoint internally is exempt from this rule.

**Comment 4 (blocking).** No `title` or annotation hint is set. Every tool needs a `title` plus the hint that applies to it.

The revised set uses fixed endpoints:

| Tool | `title` | Hint |
|---|---|---|
| `get_issue` | Get issue | `readOnlyHint: true` |
| `update_issue` | Update issue | `destructiveHint: true` |
| `delete_issue` | Delete issue | `destructiveHint: true` |

**Comment 5 (approved).** All three names are well inside the directory's limit of 64 characters per tool name.